**What `model_binding_mismatch` costs and what it does not**

`model_binding_mismatch` is the entry the Claude API returns under preserved thinking (Claude Fable 5.1, Claude Mythos 5.1 and other models with the feature) when a conversation has switched to a model that cannot read an earlier `thinking` block. Such entries are expected, they are not billed, and they do not point to a bug in the application. No test to date has seen one produce a 400. The reasoning held in those blocks is gone all the same, so a report on lost reasoning should state them next to the prefix breaks caused by edited history.